**Q: Now that Claude Fable 5.1 batches its tool calls, should each result go back in a separate user message? And do I skip calls that failed?**

Send one user message, and skip nothing. Walk through `response.content`, and for every `tool_use` block build a `tool_result` block whose `tool_use_id` is that block's `id`. A call that failed, such as a read of a missing file, still gets a block: put the error message in `content` and add `"is_error": True`. In this Python example, `FILES` is a dict mapping paths to file text:

```python
tool_results = []
for block in response.content:
    if block.type == "tool_use":
        raw_path = block.input.get("path")
        path = raw_path if isinstance(raw_path, str) else ""
        if path in FILES:
            tool_results.append(
                {"type": "tool_result", "tool_use_id": block.id, "content": FILES[path]}
            )
        else:
            tool_results.append(
                {
                    "type": "tool_result",
                    "tool_use_id": block.id,
                    "content": f"File not found: {path}",
                    "is_error": True,
                }
            )
messages.append({"role": "user", "content": tool_results})
```